`products[]=claude-tag` is a filter on the beta cost endpoint of the Claude Enterprise Analytics API, `/v1/organizations/analytics/cost`. It limits the report to Claude's usage in Slack, such as Claude's work in channels and direct messages (DMs) from members who haven't connected a Claude account. The filter also includes one-to-one DMs from members who have connected a Claude account. Those DMs bill to the sender's own seat, yet they are reported under `claude-tag` too.